`ANTHROPIC_COMPLIANCE_ACCESS_KEY` is the environment variable from which `axt-verify` reads your Compliance Access Key, and it is the only place the tool looks. No flag and no file can supply the key. The tool, Anthropic's verifier for the Access Transparency transparency log (beta), installs with Go 1.27 or newer:

```bash
go install github.com/anthropics/axt-verify/cmd/axt-verify@latest

export ANTHROPIC_COMPLIANCE_ACCESS_KEY="<your Compliance Access Key>"
```